**What happens if the admin gets to the enrollment link too late?**

*Planning our support scripts. Suppose the customer's admin opens the Verification Portal link the next morning. Can they renew it from there?*

They're sent back to you for a new one. When an enrollment link expires before an admin or owner has opened it and logged in, the Verification Portal displays **This invitation has expired** and tells the end customer to ask your platform for another link.

Links last about an hour, so the next morning is too late. Your script should create a new link for the same user profile and give it to an admin or owner who can use it right away.